# True or false: five claims about Managed Agents event deltas

These statements concern event deltas in Claude Managed Agents (beta, header `managed-agents-2026-04-01`), the `event_start` and `event_delta` events that preview an agent's text before the complete, buffered `agent.message` arrives.

**1. "I must track content-block positions myself in every language."**
False. Each Claude SDK with event delta support provides an accumulator helper that does the `index` bookkeeping (spelled `Index` in C# and Go). Manual accumulation remains possible when custom bookkeeping is needed.

**2. "The TypeScript helper sorts previews by event ID for me."**
False. Only the helpers for Go, Java, Ruby, and C# key the preview by the event's `id` (`ID` in C# and Go). In TypeScript, Python, and PHP, the application holds the map and folds each delta into the matching entry.

**3. "A subagent's thread stream takes the same opt-in as the session stream."**
True. Every thread in a multiagent session has its own stream, and each accepts `event_deltas[]` with `agent.message` or `agent.thinking`. The second value yields only an `event_start`, with no deltas after it.

**4. "The thread URL is the session URL with the thread ID inserted."**
False. The correct request is `GET /v1/sessions/{session_id}/threads/{thread_id}/stream`. There is no `/threads/{thread_id}/events/stream`, because `/events/stream` is available only at the session level.

**5. "One accumulator should serve all my open streams."**
False. The handling code can be shared, because preview events look the same on a thread stream as on the session-level stream and are reconciled the same way. The instances are separate: a client reading the session stream and two thread streams runs three accumulators, one for each connection.